**Per-parameter steps of the parametric check**

The parametric check in the design-space-explore skill, from Anthropic's Claude for Manufacturing plugin, tells Claude to go through each parameter the engineer named. First, Claude reads the current value and confirms that the parameter exists as an actual model parameter, not a dimension typed into a sketch that happens to look similar. Second, Claude tests whether changing it regenerates dependent geometry. Where the CAD tool supports it, that test can be a small probe change followed by a revert rather than a destructive test.